# Test plan: a request builder for Messages API message threads

**Component.** A function that assembles `POST /v1/messages` bodies with the `thread` field for message threads (beta, header `message-threads-2026-08-12`). A *create* request starts a thread with the full conversation, and a *continue* request adds only new messages. The tests follow the three groups into which thread fields fall.

**Group 1: create-only fields**

1. The create body contains `system` and `tools`, along with any `cache_control` attached to them.
2. No continue body has a `system` or `tools` key, not even with a `null` value.

**Group 2: fixed fields**

3. Across all requests of one thread, these are equal: `model`, `tool_choice`, `thinking`, `context_management`, `output_config`, the `skills` in `container`, top-level `cache_control` and the set of `anthropic-beta` values.
4. If the create body has top-level `"cache_control": {"type": "ephemeral"}`, the optional setting that caches each turn, then every continue body repeats it unchanged.
5. `mcp_servers` is present on each request that uses MCP servers, since the API keeps neither their URLs nor their tokens. The equality check skips each server's authorization token and compares the rest.
6. A deliberate change to `tool_choice` yields a 400 `thread_fingerprint_mismatch`, and our log line includes the field names that the error reports.

**Group 3: per-turn fields**

7. Raising `max_tokens` on turn three succeeds.
8. Changing `stream`, `stop_sequences`, `metadata` or `service_tier` between turns succeeds.
9. A field outside groups 1 and 2 is passed through without an equality check.

**Out of scope.** `fallbacks` is a special edge case for threads, so test 9 does not cover it.